`/workspace` is the default working directory of an agent in Claude Managed Agents (beta), and uploaded files are not placed there. A file resource with `mount_path: "/data.csv"` is not at `/data.csv` either, since the path is rooted under `/mnt/session/uploads/`. A prompt that points the agent at the upload should therefore give the whole location, `/mnt/session/uploads/data.csv`, rather than the bare `mount_path` value.